An MBA student writing a case study on technology adoption asks a practical question: when an AI vendor releases a new model, does everyone at a huge customer get it the same day, and does the whole workforce get the tool at once?

At JPMorganChase the answer to both is no. As Anthropic described in its November 9, 2026 article, access to Claude at the firm widens in stages. New Claude models also go through JPMorganChase's own approval process before anyone there can use them, so a release from Anthropic does not by itself make a model available to the firm's staff. These controls applied while JPMorganChase was rolling out Claude, including Claude Code, to more employees beyond engineers.